**A delimiter that Claude mentions while reasoning**

A prompt might tell Claude to close its answer with a marker such as `###`, and Claude may well write that marker while it thinks about the format. The response carries on regardless, since the Claude API does its matching outside thinking only. For the same reason the marker can't be used to cut thinking short. The request field with this behavior is `stop_sequences`.